# Troubleshooting: Bedrock requests fail through Claude apps gateway on AWS

Claude apps gateway is a private HTTPS endpoint that signs Claude Code developers in through an identity provider and forwards their model requests to Amazon Bedrock under its own IAM role. These entries cover failures after sign-in.

**Every request returns 502, and the log shows `Could not load credentials from any providers`.** The task is on the ECS EC2 launch type with no task role, or the pod is on an EKS node without IRSA (the mechanism that gives a Kubernetes service account an IAM role). Credentials then come from instance metadata, and IMDSv2's default hop limit of 1 blocks that path inside a container. Prefer task roles and IRSA; Fargate task roles and IRSA never use instance metadata. If instance credentials are unavoidable, raise the hop limit, an option that has tradeoffs:

```bash
aws ec2 modify-instance-metadata-options --instance-id <id> --http-put-response-hop-limit 2
```

**Requests return `403 AccessDeniedException`.** Check three causes:

1. The account never submitted Anthropic's one-time use case form. Submit it from the Model catalog in the Bedrock console.
2. The automatic AWS Marketplace subscription, which starts on the account's first invoke, is unfinished. After a first invoke or a fresh form submission, retry in a few minutes.
3. The task role's policy lacks the inference-profile or foundation-model ARNs. Grant `bedrock:InvokeModel` and `bedrock:InvokeModelWithResponseStream` on both families.

**Developers see `model <id> is not available on bedrock`.** The gateway log says `runs only through an inference profile here`; before gateway v2.1.295 it shows AWS's refusal, containing `with on-demand throughput`. The gateway sent a bare foundation-model ID that the region doesn't serve on demand. Under `models:`, map the model to the cross-region inference profile ID for the upstream's geography, for example an `eu.` ID in an EU region.